Sailors planning a coastal passage ask a Go-based assistant to recheck marine forecasts again and again. Each tool call adds a bulky forecast to the conversation, and the developer has written a loop that blanks out the older ones before every Claude request.

The Claude API's context editing, a beta feature, has an edit for clearing old tool results. The Anthropic Go SDK calls it `BetaClearToolUses20250919EditParam`. It is enabled with the beta `anthropic.AnthropicBetaContextManagement2025_06_27` and configured through `Trigger`, `Keep` and `ClearAtLeast`:

```go
Betas: []anthropic.AnthropicBeta{anthropic.AnthropicBetaContextManagement2025_06_27},
ContextManagement: anthropic.BetaContextManagementConfigParam{
    Edits: []anthropic.BetaContextManagementConfigEditUnionParam{
        {OfClearToolUses20250919: &anthropic.BetaClearToolUses20250919EditParam{
            Trigger:      anthropic.BetaClearToolUses20250919EditTriggerUnionParam{OfInputTokens: &anthropic.BetaInputTokensTriggerParam{Value: 30000}},
            Keep:         anthropic.BetaToolUsesKeepParam{Value: 3},
            ClearAtLeast: anthropic.BetaInputTokensClearAtLeastParam{Value: 5000},
        }},
    },
},
```

These fields belong on `BetaMessageNewParams`, sent with `client.Beta.Messages.New`. The compaction beta `compact-2026-01-12` is the wrong one for this edit.